**Q: What's a minimal curl command to register an OpenTelemetry collector for every workspace on the Claude API?**

Send a POST to the telemetry destinations endpoint (beta) with your collector's base URL and `workspaces.type` set to `"all"`:

```bash
curl https://api.anthropic.com/v1/organizations/telemetry_destinations \
    -H 'Content-Type: application/json' \
    -H 'anthropic-version: 2026-10-21' \
    -H "Authorization: Bearer $ANTHROPIC_API_KEY" \
    -d '{
          "endpoint_url": "https://gateway.example.com",
          "workspaces": {
            "type": "all"
          }
        }'
```

Replace `https://gateway.example.com` with your collector's OTLP/HTTP base URL. It must use `https` and a hostname, and should leave off `/v1/traces`, which the API appends on delivery. The destination starts in state `enabled`, and an organization can have at most 10 destinations, disabled ones included.